# Code review: a proposed Claude Code `keybindings.json`

A teammate submitted this file for `~/.claude/keybindings.json`:

```json
{
  "bindings": [
    {
      "context": "Confirmation",
      "bindings": {
        "y": "confirm:yes",
        "n": "confirm:no",
        "ctrl+d": "confirm:no",
        "ctrl+b": "confirm:previousField",
        "o": "permissionPrompt:allowBlockedOnce"
      }
    },
    {
      "context": "PermissionPrompt",
      "bindings": {
        "ctrl+1": "permissionPrompt:reportUnwanted"
      }
    }
  ]
}
```

**`y` and `n`: correct, with a caution.** This is the right way to confirm and decline with letters, and both still type normally while a text field has focus. They also act on dialogs that never show them as keys, so confirm that you want that.

**`ctrl+d`: remove.** `Ctrl+D` and `Ctrl+C` are reserved and can't be rebound. In most dialogs, pressing either one twice already closes the dialog without exiting Claude Code, and the hint after the first press tells you which of the two the second press will do.

**`ctrl+b`: harmless but useless.** Claude Code doesn't respond to `confirm:previousField`. The file stays valid with it, and the same holds for `permission:toggleDebug`. Both are unbound by default.

**`o`: two problems.** `permissionPrompt:allowBlockedOnce`, which chooses `allow once` on a `Blocked by auto mode` prompt, has to be rebound in the `PermissionPrompt` context with Ctrl or Alt on the first key. Its default is Ctrl+X O, and it requires v2.1.345 or later.

**`ctrl+1`: wrong key.** The context is right, but `permissionPrompt:reportUnwanted` takes letter keys only, with Ctrl or Alt on the first. It reports a prompt that shows the `report unwanted prompt` hint and leaves the prompt awaiting an answer. Dropping the line keeps the defaults, Ctrl+X R (v2.1.335 or later) and Ctrl+X Ctrl+R (v2.1.337 or later).